**What to hold constant while testing a review rule**

An update to Claude Code, a switch of model, or an edit to the list of test pull requests each makes two eval runs harder to compare. When the goal is to learn whether a new `REVIEW.md` rule improves `/code-review`, turn off auto-updates first, then stay on one model and one test set for all the runs. This is the first step in testing a rule before merging it with `/eval-builder`, the public beta command available in Claude Code v2.1.346 or later.